Telling one kind of background task from another in the Python Agent SDK comes down to a single string. Subagents are labeled `"local_agent"`, background MCP tool calls `"mcp_task"`, and both background Bash commands and Monitor watches `"local_bash"`; `"remote_agent"` is another value. The label is the optional `task_type` field of `TaskStartedMessage`, the message sent at task start. That message also provides `task_id`, `description`, `uuid`, `session_id` and an optional `tool_use_id`.

```python
def report(message: TaskStartedMessage) -> None:
    if message.task_type == "local_agent":
        print("Subagent started:", message.task_id, message.description)
```